A meal-planning bot is supposed to keep track of a family's favorite dishes. Its developer enabled Claude's memory tool, yet the reply stops without a meal plan and nothing appears in storage. The reply actually ends with a `tool_use` block, which is Claude's request for a memory operation:

```json
{
  "type": "tool_use",
  "id": "toolu_01C4D5E6F7G8H9I0J1K2L3M4",
  "name": "memory",
  "input": {"command": "view", "path": "/memories"}
}
```

The memory tool follows the standard tool-use loop of the Claude API. The application runs the requested operation against its own storage, puts the outcome in a `tool_result` block, and sends the conversation back so Claude can continue. A hand-written handler decides what to do by dispatching on the `command` field inside `input`. Here the value is `view`, so the handler lists the `/memories` directory.